**Reference sheet: tools and tasks in the BoardWise MCP server**

*What it is.* BoardWise is a read-only educational MCP (Model Context Protocol) server, meaning a service whose tools Claude can use. It appears as a plugin on the Claude marketplace under the tagline "Calm board-defense guidance for licensed pros," and it serves licensed professionals who have a matter before a state licensing board.

*Tool names.* The server provides four tools:

```
get_board_guidance
get_response_letter_guidance
find_relevant_guide
get_resources
```

*Tasks.* The BoardWise listing describes four uses that the plugin opens to Claude:

1. Looking up jurisdiction-specific response deadlines.
2. Generating structured outlines for response letters.
3. Searching BoardWise's library of educational guides.
4. Surfacing curated resources for licensing-board situations.

*Situations covered by the curated resources.* The listing gives five examples: complaints, CEU (continuing education unit) audits, consent agreements, hearing notices, and self-reports. It introduces them with the words "situations like," so the five are examples and not a closed set.

*Limit on the output.* All responses from BoardWise are general educational information, and the listing states that they are not legal advice. The limit holds for each of the four tasks above and for each situation, whether the subject is a hearing notice or a self-report. For response letters in particular, what the listing offers is a structured outline.